# Glossary: advisor tool and history terms for Claude Fable 5.2

**Advisor tool.** A beta tool on Claude Platform that pairs an executor model with an advisor model. The advisor has to be at least as capable as the executor.

**Executor.** The model that uses the advisor tool. When it is Claude Fable 5.2 or Claude Mythos 5.2, only two advisors are valid: `claude-fable-5-2` and `claude-mythos-5-2`. Any other choice, Claude Fable 5.1 and Claude Mythos 5.1 included, brings a 400 `invalid_request_error`. Upgrade the executor and the advisor in one change, applied to new conversations.

**Advisor `model`.** The field in the advisor tool definition that names the advisor. The value `claude-fable-5-2` works with every executor model, so you can upgrade the advisor alone and leave the executor as it is.

**Encrypted advice.** The form in which a Claude Fable 5.2 advisor returns its advice. Code that reads the advice text is affected and needs review.

**Prefix check.** The API's test of whether `system`, `tools`, or any earlier message changed after a thinking block was produced. On Claude Fable 5.2 and Claude Mythos 5.2, a failure is a 400 error. A new advisor `model` is an edit to `tools`, so sending earlier thinking blocks back after that edit fails the check.

**`drop_block`.** A value for `thinking.block_binding.prefix_mismatch_behavior`, available in beta with the `thinking-binding-controls-2026-08-01` header. The affected thinking blocks are dropped and the request continues. It is a stopgap, since dropping blocks can raise output tokens.

**Append-only history.** A conversation that only grows, as the prefix check requires. Two beta features help: compaction on demand (`compact-2026-09-04` header), where you choose when a summary replaces older turns, and mid-conversation tool changes, where a `role: "system"` message adds or removes tools. Model and platform availability is set per feature.